To check whether Claude still remembers its reasoning, the maker of a garden-design chatbot has been rereading transcripts by hand and guessing where the plan went vague. On Claude API models with preserved thinking, such as Claude Fable 5.2, each `thinking` block is bound to the system prompt, tools and messages that preceded it, so editing an earlier turn invalidates every block after the edit.

The primary detector is a diff of consecutive requests. The `prefix_diff.py` script from the preserved-thinking migration workflow compares each captured request with the next. It reads only what the chatbot sent, so it works whatever shape the response takes. The API's own signals then confirm and explain the findings: the `input_transformations` field (under the beta header `thinking-binding-controls-2026-08-01`), the unpublished diagnosis header when it appears, and the 400 text in `error` mode.